**No Resume on the agent's page: server causes to check**

**Resume** can be absent from an agent's page in the console of a self-hosted Claude Managed Agents server when risk detection is off. That's a possible cause and not a certain one, so go through the reasons that risk detection doesn't appear in the console. They include using your own authorization service, a server set up for several tenants or to reject calls with no workspace, a release without risk detection, `risk_detection.serve` set to `false`, missing database tables or privileges, and a proxy that doesn't pass `/cma-server/console/features` with the caller's `Authorization` header.